**Q: With `client.messages.stream()` in the Anthropic Python SDK, which method waits for the stream to finish? I see several and can't tell them apart.**

Three methods on `MessageStream` block until the stream has been read to completion. They differ in what they give back:

- `until_done()` only waits for the end.
- `get_final_message()` waits, then returns the accumulated `Message` object.
- `get_final_text()` waits, then returns all `text` content blocks concatenated together.

Choose `get_final_text()` when the words are all you want, and `get_final_message()` when you need the full object. On the asynchronous client each one is awaited, and on the synchronous client it is called directly.

```python
async with client.messages.stream(
    max_tokens=1024,
    messages=[{"role": "user", "content": "Say hello there!"}],
    model="claude-sonnet-5-6",
) as stream:
    message = await stream.get_final_message()
```